**Questions from a product manager about Claude Tag**

*Can Claude Tag tell me what customers are saying, with evidence?*
Yes, when an admin has connected your CRM and support tools to the channel. Tag Claude in a thread and it pulls from account notes, support tickets and feedback channels at once. Every claim comes with the messages and accounts behind it.

*I don't write SQL. Can I still get a chart?*
With the data warehouse connected, Claude writes the query and runs it. The chart is posted in the thread together with the SQL, so a teammate can read the query.

*How do I find out where the project is stuck?*
A connected ticket or project tracker covers this. Claude reads the tracker alongside the channel discussion and tells you who is blocked, what they are blocked on, and for how long.

*Will a policy answer reflect the latest wording?*
If the document store is connected, Claude reads the current version and answers from it. The reply quotes the relevant part of the document and links to it.

*Can the whole channel use what Claude builds?*
Ask for an interactive page. Anyone with access to the channel can open it. To revise it, reply with the change, and the same link updates.

*Do I have to request a fresh report each time?*
No. Claude can keep an output current by updating it in place over time, without anyone asking. This works well for a standing report, a digest or an index.